**My test asserts that any response with `stop_reason` `tool_use` contains at least one `tool_use` block. It started failing. API regression?**

The assertion is too strict once the request enables Resumable Messages, the Claude API beta that lets a turn pause and continue over several responses. Claude's calls to your client tools can arrive in earlier, paused responses, so the last response, the one that stops with `tool_use`, might hold no `tool_use` block at all.

Rewrite the test at the level of the turn. Accumulate complete `tool_use` blocks from every response, leave out skipped calls, and check that this combined set is what your code executes when the `tool_use` stop arrives. Production code needs the same change, because reading only the final response can miss calls.